A QA engineer at a clothing retailer is checking a shopping assistant's tool calls. She searches the log for "Shopper Preferences", the name her team gave the customer's saved notes, and finds no path spelled that way.

She is testing a memory store in Claude Managed Agents, a named container of text files that appears as a directory at `/mnt/memory/{store-name}` when attached to a session. In the Claude Cookbook shopping-assistant example published April 24, 2026, the store was created with the Python SDK:

```python
store = client.beta.memory_stores.create(
    name="Shopper Preferences",
    description=(
        "Personal shopping preferences for a single customer: "
        "sizes, style, budget, favorite brands, and materials to avoid."
    ),
)
```

That store was mounted at `/mnt/memory/shopper-preferences`, in lowercase with a hyphen in place of the space, so that is the string to search for. The session's `resources` list also reports the location in `mount_path`. Memory stores are in public beta, and the API may change before general availability.